"Unchecked is not 'no escape'" is a rule of the claude-for-manufacturing NCR (nonconformance report) contract, where an escape means parts at or past a customer. It applies when nobody has verified the customer locations and the parts were plausibly shipped. The fields then read:

```yaml
escape_occurred: false
escape_possible: true
escape_detected_at: null
```

The NCR also carries the named shipment check and a conditional notification draft, which says it goes only if the check finds parts shipped. The contract explains: "Silence on a plausible escape is how a contractual clock runs out unnoticed."